**Surely I can bounce `cma-server` whenever I like to finish the email setup? This is self-hosted Claude Managed Agents on Docker Compose.**

Timing matters: a restart fails any check that is running when it happens. The restart is still required, as the final step of email setup, and on Docker Compose the command is:

```bash
docker compose up -d --force-recreate cma-server
```

Two conditions apply to how you run it. Pass the same `COMPOSE_FILE` value or `-f` options that started the stack. Also use a terminal where no `ANTHROPIC_`, `CMA_`, `SSL_CERT_` or proxy variables are set. Once it finishes, `docker compose ps cma-server` should show `healthy`.